**Q: Am I right that the Check server in the Claude marketplace only handles pay runs and nothing else?**

No, its scope is wider than pay runs. The server connects Claude to the Check Payroll API, the API of the US payroll infrastructure platform Check, and payrolls are one of eight kinds of things that the marketplace listing says it manages. The full set is companies, employees, contractors, payrolls, tax parameters, filings, payments and embedded UI components. Both kinds of workers, employees and contractors, are covered, along with the companies themselves and the tax side of payroll.